"Delete stored reflections" is the control that removes saved monthly recaps in Claude. It sits at the bottom of the Reflect page and works whether memory is on or off. The control matters because turning memory off only hides stored recaps and does not delete them. The monthly recap, a summary of how a person has been using Claude, is offered on Free, Pro, Max, and Ultra plans and is visible only while memory is on.